A sports ticketing team restricts outbound traffic from its Kubernetes pods, then adds a seat-map tool for Claude. The route's host and port are correct, yet the log says `DNS lookup failed`.

The team runs an MCP tunnel in Claude Enterprise, installed with Helm, whose proxy forwards Claude's requests to internal Model Context Protocol (MCP) servers. When the chart's egress policy is on, the server also has to appear in the top-level value `networkPolicy.egress.mcpServers` in `values.yaml`. A missing entry can produce `upstream connection failed` or `DNS lookup failed`.

Adding only the seat-map server carries a risk. A default rule allows all pods in the release's namespace, and the first entry ends that rule. If the list is empty, the team adds its other servers in the same edit, then applies the change. Research preview tunnels need release 3.0.0 or later for these instructions.